The scoring method of the hiring-screener skill in Anthropic's small-business plugin handles a rubric criterion with no evidence by marking it with a dash. Per the skill's `rubric.md`, the weight of a dashed criterion is removed from both the points earned and the weight assessed. Evidence is quoted for every criterion that does receive a score. In the skill's sample calculation, 35 + 25 + (20 × 2/3) = 73.3 points, divided by 80 of assessed weight, yields a reproducible score of 92.